**Is streaming in Anthropic's PHP library an argument I add to `create`?**

It has its own method. In the Anthropic PHP SDK, `$client->messages->create(...)` returns a complete message, and its content blocks are in `$message->content`. For streaming, call `$client->messages->createStream(...)`, which returns a Server-Sent Events (SSE) stream that you iterate with `foreach`:

```php
$client = new Client();

$stream = $client->messages->createStream(
    maxTokens: 1024,
    messages: [['role' => 'user', 'content' => 'Hello, Claude']],
    model: Model::CLAUDE_OPUS_5_6,
);

foreach ($stream as $event) {
    echo $event->type . PHP_EOL;
}
```

The loop prints each event's type on its own line. Events arrive one by one only if the HTTP client returns the response body incrementally. With Guzzle as the discovered client, the SDK sets that up automatically.